When a nightly run fails, a film-subtitle studio wants to resend the exact Claude API request it saved, while printing the model name in its retry log. The Go code must both inspect the request and leave it intact.

The Anthropic Go SDK handles this in two calls. `UnmarshalJSON` fills the struct so that its fields are readable, and `param.SetJSON` (SDK v1.20.0 or later) attaches the original bytes, avoiding the losses that a plain unmarshal and marshal can cause.

```go
var params anthropic.MessageNewParams
if err := params.UnmarshalJSON(saved); err != nil {
	panic(err)
}
param.SetJSON(saved, &params)
fmt.Println(params.Model)
message, err := client.Messages.New(context.TODO(), params)
```

For `MessageNewParams`, the attached JSON is sent in place of the struct's body fields. Editing one, such as `params.MaxTokens`, doesn't change what goes out.